**`evaluated_permission` is an `Option`. For a custom tool call in Claude Managed Agents, I've handled `Allow` and `Ask` in Rust. What goes in the remaining arms?**

Two arms remain in Managed Agents (beta). On `Deny`, send nothing, because the server answers that `AgentCustomToolUse` call itself. On `None` or any other value, don't run the tool. Leave the loop with an error instead:

```rust
use anthropic::types::beta::sessions::events::BetaManagedAgentsAgentEvaluatedPermission as Permission;

// last arms of `match &call.evaluated_permission`
Some(Permission::Deny) => {}
other => {
    let problem = format!("Not running {}: its permission is {other:?}", call.id);
    return Err(anthropic::Error::other(problem));
}
```

Returning `anthropic::Error::other(...)` ends your loop only. The session stays open.